The `ant auth login` command of the `ant` CLI opens your browser for a Claude API sign-in.

```bash
ant auth login
```

The first time, you pick an organization, a step that applies only if you belong to more than one, and then you pick a workspace. Afterward the CLI stores an access token on your computer for the workspace that you selected.